**Is background summarization on if you configured nothing?**

On a Pro, Max, Ultra, or Team plan, Claude Code summarizes conversations in the background ahead of compaction without any configuration, provided the session is one where that feature is available. Some older releases differed: between v2.1.219 and v2.1.283 the default value was `false`. The feature is precompute compaction, and the true-or-false key behind it, now unset by default, is `precomputeCompactionEnabled`. User, project, local and managed settings files can each hold it, for example to opt out:

```json
{ "precomputeCompactionEnabled": false }
```